**What goes in my Maven or Gradle build to trace Claude from Java?**

*One project uses Maven and the other uses Gradle. Neither has any OpenTelemetry dependency today.*

Both projects need the Anthropic Java SDK, `com.anthropic:anthropic-java`, at version 3.27.0 or later. Add it, or update it if the build file already declares it.

Maven:

```xml
<dependency>
    <groupId>com.anthropic</groupId>
    <artifactId>anthropic-java</artifactId>
    <version>3.27.0</version>
</dependency>
```

Gradle:

```kotlin
implementation("com.anthropic:anthropic-java:3.27.0")
```

Because neither project uses the OpenTelemetry SDK yet, also add `io.opentelemetry:opentelemetry-sdk` and `io.opentelemetry:opentelemetry-exporter-logging`. Take the latest version of each from Maven Central. Together they supply the OpenTelemetry SDK and a console exporter that prints spans. A Java application that already uses the OpenTelemetry SDK doesn't need this extra step.